**Which Haiku model came out in October 2026?**

The Claude model released on October 7, 2026 for high-volume, latency-sensitive tasks was Claude Haiku 5.5. A developer who wants to call it through the Claude API selects it by model ID, the exact string that names a model on a platform. For this model on the Claude API, that string is `claude-haiku-5-5`.